**What if I enter a due date that's wrong under our court's local rules? Does the clinic deadline tracker notice?**

Don't rely on it to. The `/deadlines` skill in the legal-clinic plugin from anthropics/claude-for-legal states that when a student logs a due date contradicting local rules, it doesn't catch the conflict. Its `--add` mode applies only a rough plausibility check against typical ranges for a filing type, intended to catch gross errors in the student's own math. The skill cites the local-rules gap as a reason to calendar any non-routine deadline with this marker:

```
[VERIFY: confirm against local rule]
```